**Evaluation plan: comparing a Claude Opus model with Claude Fable 5.2 fairly**

**Question.** A team building a data-pipeline debugging agent on the Claude API wants to know whether it needs Claude Fable 5.2.

**Order of trials.** Run the evals on the latest Claude Opus model first, because that is where most workloads should start. If results miss the bar, raise effort and run them again. Only a continued miss at higher effort justifies a move to Claude Fable 5.2, which is designed for demanding reasoning and long-horizon agentic work.

**A confound to control.** Some trials hand a half-finished conversation from one model to another. Earlier reasoning is stored in thinking blocks, and whether those survive depends on which models are involved:

- Handing work from Claude Opus 5.6 or Claude Sonnet 5.6 to Claude Fable 5.2 drops the first model's reasoning. The same holds when the destination is Claude Mythos 5.2.
- Handing work from most other models keeps it. Claude Fable 5.1 to Claude Fable 5.2 is one such case, and so is a move in either direction between Claude Fable 5.2 and Claude Mythos 5.2.
- Handing work from Claude Fable 5.2 or Claude Mythos 5.2 to Claude Opus 5.6 keeps it. Every other destination outside the pair, Claude Fable 5.1 among them, runs those turns without it.

**Consequence for scoring.** A trial that escalates from Claude Opus 5.6 gives Claude Fable 5.2 a history without prior reasoning, whereas one that starts on Claude Fable 5.1 gives it a history with reasoning. Record the starting model for every handoff trial and score those groups apart from single-model runs.